A credential in a Claude Managed Agents vault can be created, archived or deleted, and an MCP OAuth credential can also fail to refresh. Archival and deletion may target the credential itself or result from the same action on its vault, and after deletion there is no object to fetch. The webhooks for these cases are `vault_credential.created`, `vault_credential.archived`, `vault_credential.deleted` and `vault_credential.refresh_failed`. This Python handler fragment reacts to the last one:

```python
data = event.data
match data.type:
    case "vault_credential.refresh_failed":
        alert_oncall(data.vault_credential_id)
```